Can PDFs be sent to Claude under a zero data retention arrangement? The answer is yes with one exception to check first. Restrictions apply to the group that Claude Platform calls Covered Models, so the model named in the request matters. Apart from those restrictions, the feature that processes the documents, Claude's PDF support, is marked as eligible for zero data retention, abbreviated ZDR.